A general counsel published company rules for AI use last year. Now a team wants to launch a new AI feature, and she asks whether anyone has compared it with what those rules promise.

The aia-generation skill makes that comparison a step called the "AI policy diff." The skill belongs to the ai-governance-legal plugin in Anthropic's claude-for-legal repository and drafts AI impact assessments. It says every assessment should be cross-checked against the AI policy commitments recorded in the plugin's configuration file:

```
~/.claude/plugins/config/claude-for-legal/ai-governance-legal/CLAUDE.md
```

Claude is told to flag every mismatch. A flag does not settle the matter: either the policy or the design has to change before deployment. For the general counsel, each conflict becomes a choice between updating the commitment and altering the feature.